The setup notes for a birdsong-catalog project list two home-made variables for the same Amazon Bedrock token: one for the application code and one for terminal experiments. New contributors keep setting only one of them.

A single standard name covers both uses. `AWS_BEARER_TOKEN_BEDROCK` holds a Bedrock bearer token, which authenticates requests to Claude in place of AWS credentials.

```bash
export AWS_BEARER_TOKEN_BEDROCK="your-bearer-token"
```

The Anthropic SDK picks the variable up whenever it resolves credentials from the environment, so the application needs no code to load it. The `ant` CLI reads the same variable for its requests to the `bedrock-runtime` endpoint, and uses the default AWS credential chain only when the variable is not set.

The variable is not the only route. An SDK client can also be given the token in code, for example `AnthropicBedrock(api_key="your-bearer-token", aws_region="us-west-2")` in Python.